An office manager at a thirty-person logistics firm is tired of reimbursing separate personal subscriptions. She wants one bill, one company login and a way to control spending. Claude's Team plan and both Enterprise plans provide these. Anthropic's pricing page lists single sign-on (SSO), central billing and administration, and spend controls on all three.

They also share domain verification, restricting org creation, admin controls for remote and local connectors, enterprise deployment for the Claude desktop app, usage analytics, organization-wide skills deployment and setting org instructions.

Upgrading the staff's personal accounts wouldn't help. Free, Pro, Max and Ultra are marked No on every security and administration feature listed for them, including SSO and central billing, and they have no organization-level spend controls. Team already covers her three requirements.